Staff at a property management company use Claude with tools that update work orders. The developer's screening service sees user requests, yet never hears about a tool action or an uploaded file.

Inference hooks (Claude Enterprise only) send your AI security server signed requests called frames, and two of the three kinds depend on an organization setting:

| Frame | When it is sent | Condition |
| --- | --- | --- |
| Prompt | Once per governed inference request, before inference starts | Governed request |
| Tool call | When a model response contains tool calls, before any runs | **Validate tool calls** on |
| File | Before the file is stored | **Check files** on, and a file check covers the file |

To vet work order updates before they execute, the organization needs **Validate tool calls** turned on. For all three frames, Anthropic waits until the server responds or the verdict timeout elapses.